**`claude-haiku-4-5` is executor-only**

`claude-haiku-4-5` fits one of the two roles in the Claude API's advisor tool (beta). It can be the executor, the request's `model` that does most of the token generation. It cannot be the advisor, the `model` in the tool definition, for any executor at all, including another `claude-haiku-4-5`. That makes it unique, because each of the other supported executors accepts its own ID as advisor. A valid setup looks like this:

```json
{
  "model": "claude-haiku-4-5",
  "tools": [{"type": "advisor_20260301", "name": "advisor", "model": "claude-sonnet-4-6"}]
}
```